`client.beta.messages.create` in the Claude API Python SDK accepts a `diagnostics` argument that enables cache diagnostics, which reports where consecutive prompts diverged. Turn 1 opts in with `None`. Turn 2 keeps the system prompt, extends the history with `r1.content` and a new user message, and references `r1.id`.

```python
client = anthropic.Anthropic()
SYSTEM = "You are an AI assistant analyzing a large document. <document>...</document>"

r1 = client.beta.messages.create(
    model="claude-opus-5-6",
    max_tokens=1024,
    cache_control={"type": "ephemeral"},
    system=SYSTEM,
    messages=[{"role": "user", "content": "Summarize section 1."}],
    diagnostics={"previous_message_id": None},
)

r2 = client.beta.messages.create(
    model="claude-opus-5-6",
    max_tokens=1024,
    cache_control={"type": "ephemeral"},
    system=SYSTEM,
    messages=[
        {"role": "user", "content": "Summarize section 1."},
        {"role": "assistant", "content": r1.content},
        {"role": "user", "content": "Now summarize section 2."},
    ],
    diagnostics={"previous_message_id": r1.id},
)
```